A postdoc has merged lung samples from several donors and can see on her plots that the batches look better mixed. Her supervisor wants numbers, not pictures. The scvi-tools skill in Anthropic's bio-research plugin (knowledge-work-plugins repository) answers this with the `scib-metrics` package, installed by `pip install scib-metrics`. Its `Benchmarker` scores several embeddings of the same data side by side: plain PCA from before integration, the embedding from scVI (unsupervised batch correction), and the one from scANVI (the version that uses cell type labels).

```python
from scib_metrics.benchmark import Benchmarker

bm = Benchmarker(
    adata,
    batch_key="batch",
    label_key="cell_type",
    embedding_obsm_keys=["X_pca", "X_scVI", "X_scANVI"]
)

bm.benchmark()
bm.plot_results_table()
```

Here `adata` is her AnnData object. `bm.benchmark()` runs the comparison, and `bm.plot_results_table()` draws the table of results that she can hand over.